`folder-selling` is a skill in the Folder plugin from the Claude Marketplace, and it covers selling or giving away files and folders from Folder. The listing names its topics: connecting Stripe, what can be sold, prices, free downloads and emails, previews, changes, and how a product did. Both paid and free distribution fall within this one skill.